Before a board meeting, the finance lead of a startup with a brand-new daily medicine for a long-term condition needs a rough sense of how big late-stage development will be. Anthropic's clinical-trial-protocol skill, found in the anthropics/healthcare GitHub repository, gives two typical figures for a new chemical entity on the NDA (New Drug Application) pathway.

The number of pivotal trials is "typically 2 adequate & well-controlled Phase 3 trials". The safety database is "typically 1500+ patients for chronic use", so that figure applies to a drug like hers, taken long term. The skill presents both as typical values; Claude is told to extract the actual requirements from approved trials found through Drugs@FDA and ClinicalTrials.gov. The skill's README adds that its protocols do not substitute for professional biostatistician review or FDA Pre-Submission meetings.